A finished-looking design whose hero image is a generic landscape of clouds and hills, where the owner's product photo was expected, is showing the template's default placeholder. No error warns of it. The substitution happens silently whenever an image field is handed a URL, a file path, an empty string, or an `asset_id` that is stale or invalid. This account of Canva autofill comes from the gotchas file of the canva-creator skill in Anthropic's small-business plugin.